# How to open network access for a Claude Tag channel

Claude Tag sessions in Slack channels can't reach a host until something allows it. Match the failure to one of the four procedures below. Channel, workspace and **Slack** pages are at `claude.ai/admin-settings/claude-tag`, and a bundle is a grouping of access items that applies to chosen places.

**Let a command reach specific hosts.** When a command such as `curl` calls a host through Agent Proxy, add each host as a domain that applies to the channel. One way is to open a bundle that applies there and choose **Add > Domain**. If the service needs credentials, use a connector rather than a domain entry.

**Unblock a host that is already allowed.** For commands that Claude runs in the sandbox, a blocked domain can refuse a request even though the host is otherwise allowed.

1. Check each bundle that applies to the channel.
2. On the bundle's page, look under **What's in it** for the entry with the **Blocked** badge.
3. Select **Edit** or **Remove** from the entry's menu.

**Clear "blocked by the network egress proxy".** In an Anthropic-hosted environment, this message comes from Claude's built-in fetch tool. Adding a domain or a connector has no effect on it. Give the channel an environment that allows the host.

**Grant broad access.** Open the **Advanced** tab of the channel's page, the workspace's page, or the **Slack** page. In the **Environment** setting, pin an organization-scoped environment whose network access level is Full access.

**Verify.** Start a new thread and repeat the request. If the change worked, the fetch that failed earlier succeeds there.